**Briefing: Visier in the Claude marketplace**

Visier appears in the Claude marketplace as an integration that a user can add to Claude. The listing is at claude.com/marketplace/plugins/visier and carries an "Add to Claude" link. Its one-line summary reads: "Find people, productivity and business impact insights."

*What a user does with it.* The user puts questions to Vee, and those questions concern the people and work data that the user has in Visier. In the listing's words, "Ask Vee questions about your people and work data in Visier." Visier is therefore where the data sits, and Vee is the name to which the questions are addressed.

*What the answers cover.* According to the listing, the integration gives insights in four areas:

1. Work performance
2. Employee satisfaction
3. Attrition predictions
4. Retention of key team members

The last two are related, since attrition refers to people leaving and retention refers to keeping them. The listing words them differently, though: attrition comes in the form of predictions, and retention is scoped to key team members.

*The condition.* The listing ends its description with one prerequisite: "Requires a Vee subscription." A team that wants to ask about satisfaction, performance, attrition or retention through the Visier integration needs that subscription as well as the integration added to Claude.